**Who builds the request? The first question about preserved thinking**

On Claude models with preserved thinking, every `thinking` block has a signature recording the conversation that produced it. When the block is sent back, the Claude API compares three parts of the new request with that record: the `system` prompt, the `tools` array and the `messages` array. Models without preserved thinking do not run this check.

Whether a project has migration work depends on who assembles those three parts. Claude Code, claude.ai and Claude Managed Agents manage the history themselves, and that leaves nothing to migrate. The Claude Agent SDK qualifies under one condition, which is that the system prompt handed to it stays the same.

An application that builds its own requests has to examine all code that produces or alters `system`, `tools` or `messages` between two requests of the same conversation. The request builder is only the most visible place. The others fall into three groups:

- **Content management:** compaction or truncation, reminder or context injection, and media handling.
- **Lifecycle events:** persistence and resume, meaning anything that reloads a conversation from a store and renders it again, plus process restarts and deploys.
- **Composition:** plugin or MCP connections, sub-agent transcripts, and model switching.

The platform also has to be identified: the Claude API, Claude Platform on AWS, Amazon Bedrock, Google Cloud Vertex AI or Microsoft Foundry. Where a platform offers the related betas, their names are the same as elsewhere, but each platform accepts them in its own way. Confirm availability and the way to pass a beta in that platform's own documentation.